To save the events of a Claude Managed Agents (beta) conversation as JSON without writing code, open the session in the Claude Console's session viewer, where events can be filtered and then copied or downloaded. The same view arranges the conversation by model request and displays thinking, streaming message text, and each tool call's inputs and results. The session viewer calls this view the transcript.